An exact comparison against a tool call's string parameter can miss when the string ends in a newline, so code migrating from Claude Opus 4.1 or earlier to Claude Fable 5.2 should tolerate trailing newlines in such matches. Logic that branches on why a Messages API response ended also needs to cover two cases as part of this move. Those stop reasons are `refusal` and `model_context_window_exceeded`.